**Replaying a conversation on a message thread**

Replaying a conversation means editing your own copy of it and sending that copy in a new create request. On a Claude Messages API message thread, this is how async tool fixes that touch `tools` or past messages are applied, such as renaming a custom `wait` tool or turning async calls into ordinary calls. A missing wait tool is handled the same way, since a continue request can't send `tools` and so has no means of declaring it.